An email lands on Monday asking a logistics consultant to assess a new warehouse location. A written brief is attached. By Friday she owes a cost projection, a presentation, and a meeting where her partners can look it over, and she doesn't want to retype the background at each stage.

Anthropic describes a workflow for this in Claude for Microsoft 365, its product that puts Claude inside Outlook, Word, Excel, and PowerPoint. It calls the workflow turning an email into a deliverable, and it has five steps:

1. Triage email.
2. Open the brief in Word.
3. Build the model in Excel.
4. Make the PowerPoint deck.
5. Draft the review invite.

Context carries across each step, because the apps share one conversation. The final invite is only drafted: it opens in Outlook's native compose form and waits for her to click send.